Simplicity for teams, easier everyday work use for end users, and easier governance for admins are the reasons Anthropic gives for moving away from the separate chat and Cowork experience. They are Anthropic's own claims about having one unified Claude. The company puts them forward on the page for an on-demand webinar aimed at admins and security teams, which is called "Unified Claude: Security and admins Q&A session".